# How the `mcp-inspector` launcher dispatches a command

The MCP Inspector, a tool for connecting to Model Context Protocol servers, ships three clients: a web client, a command-line client (CLI), and a terminal user interface (TUI). The `mcp-inspector` binary is none of these. It is a launcher that consumes its own flags and hands every remaining argument to one client. Because each client declares its own flag set, an option that is valid in one may be unrecognized in another. `--method`, for instance, exists only in the CLI.

Three mode flags choose the client: `--web`, `--cli`, and `--tui`. With none of them, the launcher picks `--web`. With more than one, it fails with `Specify at most one of --web, --cli, or --tui.`

Position matters. The launcher reads from the left and stops at the first argument it does not own. That argument and everything after it go to the client unchanged, so a mode flag has to come first.

Help and version follow from this division of labor:

```bash
mcp-inspector --help          # the launcher's own help, then exit
mcp-inspector --cli --help    # forwarded: the CLI's help
mcp-inspector -V              # version, printed by the web client
mcp-inspector --cli -V        # version, printed by the CLI
```

The launcher answers `-h` / `--help` itself only when no mode flag is present. It lists `-V` / `--version` in its help text but never acts on that flag. The selected client receives it and prints the Inspector version.

One program in the package sits outside this scheme. `mcpdo`, the experimental connection client, is installed as a second, separate bin. The launcher does not route to it, and it takes no mode flag.